**What's this warning about two environment variables being set?**

*Beginner here. I copied a teammate's shell config, created a Claude client with no arguments, and saw a warning. How does the SDK choose what to log in with?*

When you pass no credential, the Python v2 and TypeScript v1 Anthropic clients (API version `2026-10-21`) go down this list and use only the first match:

1. `ANTHROPIC_API_KEY`
2. `ANTHROPIC_AUTH_TOKEN`
3. The profile named by `ANTHROPIC_PROFILE`
4. The workload identity federation variables
5. The active profile on disk

If both of the first two are set, the client picks the API key and logs a warning once, which is probably what you saw. To use the token, unset `ANTHROPIC_API_KEY` or pass the token in code.